**Keeping a follow-up query alive after an error result (Claude Agent SDK)**

When a second query, such as `/compact` to summarize the conversation, must run even if the first one fails, the first loop needs protection. The reason is that an error result from a single-shot `query()` is followed by an exception: Python raises it and TypeScript throws it. Catch it with `try`/`except` in Python or `try`/`catch` in TypeScript.

```python
from claude_agent_sdk import query, ClaudeAgentOptions, ResultMessage


async def main():
    try:
        async for message in query(
            prompt="Explain what this project does",
            options=ClaudeAgentOptions(max_turns=2),
        ):
            if isinstance(message, ResultMessage) and message.subtype == "success":
                print(message.result)
    except Exception as error:
        print(f"Session ended with an error: {error}")
    # The follow-up query goes here
```